Claude Opus 5.6 and Claude Sonnet 5.6 come with a default prompt for threshold compaction (the Claude Messages API's beta `compact_20260112` edit, which summarizes older context) that has three rules about protected values. Values that the system prompt or system messages say not to reveal are to be left out. The rule guarding each value is to be kept. What the user shared may be included. Setting `instructions` removes that prompt, so a custom prompt should restate all three rules. Confidential values can still end up in a summary, so keep it away from end users.